**Knowing when Claude has finished using tools**

A single request and response is not enough when Claude needs several tools to answer a question through the Claude API, since each tool result may lead to another tool request. The signal that Claude is done is a response with no tool request in it, and that response is the final answer. Until such a response arrives, the application keeps executing the requested tools and calling Claude again. Code that repeats these steps until Claude stops requesting tools is called a conversation loop.